**Models only Anthropic-hosted Foundry lists for adaptive thinking**

Microsoft Foundry (hosted on Anthropic) covers ten models for adaptive thinking via the Messages API that Microsoft Foundry (hosted on Azure) leaves off its list. With adaptive thinking, Claude works out for each request whether to reason and at what length. The ten are:

- Claude Fable 5.2, Claude Fable 5.1, Claude Fable 5
- Claude Mythos 5.2, Claude Mythos 5.1, Claude Mythos 5
- Claude Opus 5.6, Claude Opus 4.7, Claude Opus 4.6
- Claude Sonnet 4.6